The Investment Banking plugin for Claude is used to produce the documents and models of investment banking workflows. Its marketplace listing states the purpose in one line: "Build deal materials, strip profiles, pitch decks, and merger models for investment banking workflows." The outputs named there are four in number, running from deal materials and strip profiles to pitch decks and merger models.